An operations engineer has a chat assistant that suggests terminal commands for diagnosing failed deployments. Today she copies each suggestion into a terminal, runs it and pastes the output back into the conversation. She wants that loop automated.

The Anthropic-provided bash tool on the Claude API is meant for cases where Claude needs to execute shell commands. It is a client-side tool: Anthropic defines its name and schema, while the execution takes place in the developer's code. Claude emits a command, and her harness (the program that receives tool calls and carries them out) runs it. The commands therefore execute in an environment she operates, which suits inspecting her own deployment machines. Anthropic provides a reference implementation of the bash tool, giving her a starting point for the executing side.